# Spot the errors: a broken curl request for a scheduled deployment

The draft below tries to create a scheduled deployment, the Claude Managed Agents beta feature that starts a session on a cron schedule. It contains five mistakes.

```bash
curl -fsSL https://api.anthropic.com/v1/deployments \
  -H "x-api-key: $ANTHROPIC_API_KEY" \
  -H "anthropic-version: 2026-10-21" \
  -H "content-type: application/json" \
  -d @- <<EOF
{
  "name": "Status monitor",
  "agent": "$AGENT_ID",
  "initial_events": [],
  "schedule": {"type": "cron", "expression": "*/30 * * * * *", "timezone": "New York time"}
}
EOF
```

**Answers.**

1. The beta header is absent. The SDK sets `managed-agents-2026-04-01` automatically for `client.beta.deployments.*` and `client.beta.deployment_runs.*`, but curl must send it explicitly.
2. `environment_id` is missing. It is required along with `agent`, both shaped as in `sessions.create`.
3. `initial_events` is empty. At least one `user.message` or `user.define_outcome` is needed.
4. The expression aims at 30-second intervals. Minute-level granularity is the maximum.
5. `timezone` must be an IANA name such as `America/New_York`.

The corrected request fires every minute and also enables `async_tools`, which new deployments should set:

```bash
curl -fsSL https://api.anthropic.com/v1/deployments \
  -H "x-api-key: $ANTHROPIC_API_KEY" \
  -H "anthropic-version: 2026-10-21" \
  -H "anthropic-beta: managed-agents-2026-04-01" \
  -H "content-type: application/json" \
  -d @- <<EOF
{
  "name": "Status monitor",
  "agent": "$AGENT_ID",
  "environment_id": "$ENVIRONMENT_ID",
  "async_tools": {"type": "enabled"},
  "initial_events": [
    {"type": "user.message", "content": [{"type": "text", "text": "Check service status."}]}
  ],
  "schedule": {"type": "cron", "expression": "* * * * *", "timezone": "America/New_York"}
}
EOF
```

The Python equivalent is `client.beta.deployments.create(...)`, whose arguments use the same names as the JSON body: `name`, `agent`, `environment_id`, `async_tools`, `initial_events` and `schedule`.